With threshold compaction (beta) enabled on a Claude Messages API request, the summarizing work takes place on the server. The API first detects that input tokens have reached the trigger threshold. It then generates a summary of the current conversation and creates a `compaction` block that contains it. Finally, it continues the response using the compacted context. The client's part comes afterward, when it appends the response to its messages for the next request.